Getting OpenTelemetry spans for Claude API calls made through the Anthropic Python SDK starts with one setup step that has to happen early. A tracer provider must be in place ahead of the first SDK call you want traced. Build and configure the provider, import `trace` from `opentelemetry`, and hand the provider to `trace.set_tracer_provider`.

```python
from opentelemetry import trace

# provider is an already configured TracerProvider
trace.set_tracer_provider(provider)

# Anthropic SDK calls that should be traced come after this point
```